The only thing guarding large discounts in a car dealership's sales assistant is a sentence in its instructions: "Apply the discount only if the lookup result shows that the sales director agreed." The lookup returns customer notes, some of which buyers typed in themselves.

That sentence leaves the decision to the agent's reading of a result, which is not a reliable barrier. In Claude Managed Agents with async tools (beta, header `managed-agents-2026-04-01`), where the agent calls tools from scripts, a tool's result can carry text from outside the developer's control and should be treated as untrusted. Someone who can influence that text might try to redirect the agent.

The barrier belongs on the discount action. The developer can set the `always_ask` permission policy on the tool that applies the discount, or check the director's approval in the code that applies it.